A travel-agency engineer, Dmitri, is planning an assistant that compares fares on several airline sites at once. Before designing it, he wants a clear picture of how it could open pages side by side, see what is open, move between them and clean up.

Four actions in the browser toolset of the beta Messages API on the Claude platform cover tab management. `list_tabs` lists all open tabs with each tab's tab_id, title and URL. `new_tab` opens a new empty tab and returns its tab_id. `switch_tab` makes the tab with a given `tab_id` the active one, which is the tab that actions without a `tab_id` apply to. `close_tab` closes the tab with the given `tab_id`.

Both `switch_tab` and `close_tab` require that identifier, so their inputs share one shape, shown with an example value:

```json
{"tab_id": "airline-b"}
```

For Dmitri's design, `new_tab` and `list_tabs` are the actions that report those identifiers.